**We haven't migrated off Claude 4 yet. Give me the exact 4-series IDs where thinking works.**

Six Claude 4-series models support thinking, the feature in which Claude reasons through a problem before it answers. Four are Opus models: `claude-opus-4-8`, `claude-opus-4-7`, `claude-opus-4-6` and `claude-opus-4-5-20251101`. One is a Sonnet model, `claude-sonnet-4-6`, and one is a Haiku model, `claude-haiku-4-5-20251001`. Copy the IDs carefully, since the Opus 4.5 and Haiku 4.5 entries include a date suffix and the other four don't. If your service runs on any of these six, you don't need to move to a 5-series model to use thinking.